**I describe the job in a `user.define_outcome` event. Does `auto` count that as coming from me?**

Yes. In Claude Managed Agents (beta), the `auto` permission policy has the server check each tool call and then allow it, deny it or pause it for approval. When it does so, it takes the description in a `user.define_outcome` event and the text of `user.message` events as your instruction. That includes end-user text you relay, so a customer's words pasted into either place are treated as yours. The policy exists for long runs, where a person can't approve every call and the server checks each one instead. It isn't a human checkpoint: for any tool whose calls a person must review before they run, set `always_ask`.